The `user.message` event carries a message from the client to the agent in a Claude Managed Agents session. With async tools (beta, header `managed-agents-2026-04-01`), the client can send this event while tool calls are still open, and it doesn't have to wait for the session to go idle. The API also accepts a `user.message` when the session is at `requires_action`. Acceptance is not unconditional, since the API still rejects a message in a few cases.